`client.Beta.Vaults.Credentials` is the beta service in the Anthropic Go SDK (anthropic-sdk-go) for managing the credentials held in a vault. It offers seven methods: `New`, `Get`, `Update`, `List`, `Delete`, `Archive` and `MCPOAuthValidate`. Every one of them calls an endpoint nested under `/v1/vaults/{vault_id}/credentials`, so each request path identifies the vault that the credential belongs to.

```go
client.Beta.Vaults.Credentials.New              // POST   /v1/vaults/{vault_id}/credentials
client.Beta.Vaults.Credentials.List             // GET    /v1/vaults/{vault_id}/credentials
client.Beta.Vaults.Credentials.Get              // GET    /v1/vaults/{vault_id}/credentials/{credential_id}
client.Beta.Vaults.Credentials.Update           // POST   /v1/vaults/{vault_id}/credentials/{credential_id}
client.Beta.Vaults.Credentials.Delete           // DELETE /v1/vaults/{vault_id}/credentials/{credential_id}
client.Beta.Vaults.Credentials.Archive          // POST   /v1/vaults/{vault_id}/credentials/{credential_id}/archive
client.Beta.Vaults.Credentials.MCPOAuthValidate // POST   /v1/vaults/{vault_id}/credentials/{credential_id}/mcp_oauth_validate
```